**`"ttl": "1h"` in Claude prompt caching**

`"ttl": "1h"` gives a Claude API prompt cache entry a time-to-live (TTL) of 1 hour in place of the 5-minute default. The key goes inside the `cache_control` object on a content block, next to `"type": "ephemeral"`, and its value is the string `"1h"`. In this Anthropic Python SDK request to Claude Opus 5.6, the system prompt's text block carries the setting:

```python
response = client.messages.create(
    model="claude-opus-5-6",
    max_tokens=16000,
    system=[{
        "type": "text",
        "text": "You are an expert on this large document...",
        "cache_control": {"type": "ephemeral", "ttl": "1h"}  # 1 hour TTL
    }],
    messages=[{"role": "user", "content": "Summarize the key points"}]
)
```